Someone on a crossword-publishing team built a quick HTML page to display an agent's runs, and it works only because an API key is pasted into its JavaScript. The developer who inherited it wants a browser view without a key sitting in the page.

The `ant` CLI offers one for Claude Managed Agents sessions, through a beta subcommand:

```sh
ant beta:sessions connect <session-id> --web
```

The command starts a local server on `127.0.0.1` and serves the Console's session viewer from it. The page in the browser talks only to that local `ant` process. The process makes the Claude API calls itself, so credentials never leave the CLI. The CLI finds them in its usual way, for example from `ANTHROPIC_API_KEY` or a profile. The server keeps running until Ctrl+C, and the URL it prints works once, within two minutes.